**Keeping rewind data when a TypeScript agent run fails (Claude Agent SDK)**

A run that ends in an error result can still leave you holding the two values a file rewind needs: the checkpoint UUID and the session ID. The message loop stores them before the exception arrives, since a single-shot `query()` yields the error result first and throws afterward. Catching the throw lets the script continue:

```typescript
try {
  for await (const message of response) {
    // capture checkpointId and sessionId here
  }
} catch (error) {
  console.error(`Session ended with an error: ${error}`);
}
```

No result message is yielded for connection or process failures. The checkpointing example tests `if (checkpointId && sessionId)` before offering a rewind.